`ant organization:service-accounts`, `ant organization:federation:issuers` and `ant organization:federation:rules` are the `ant` CLI commands for the three Workload Identity Federation (WIF) resource types in the Claude Admin API. They cover service accounts, federation issuers and federation rules, in that order. The Anthropic Python SDK exposes the same endpoints as `client.organization.service_accounts`, `client.organization.federation.issuers` and `client.organization.federation.rules`. Either route needs an OAuth access token with the `org:admin` scope.

```python
import anthropic

client = anthropic.Anthropic()
rules = client.organization.federation.rules.list()
```